A designer on a bank's research publishing team wants to know where the look and the graphs of an AI-generated company preview are defined, and whether the assistant improvises the chart code each time. The earnings-preview-single skill in the S&P Global plugin (Anthropic's financial-services repository) takes its complete HTML template, CSS and Chart.js configuration from `report-template.md`. It forbids custom inline Chart.js code and requires the template's helper functions, which it describes as pre-built and debugged. Six helpers cover Figures 1, 2, 3, 5, 6 and 7:

```js
createRevEpsChart(canvasId, labels, revenueData, epsData, revLabel)     // Figure 1
createMarginChart(canvasId, labels, grossMargins, opMargins)            // Figure 2
createRevGrowthChart(canvasId, labels, growthData)                      // Figure 3
createAnnotatedPriceChart(canvasId, labels, prices, earningsDates, ticker) // Figure 5
createCompPerfChart(canvasId, labels, datasets)                         // Figure 6
createPEChart(canvasId, companies)                                      // Figure 7
```

Claude is told to use these exact functions to create the charts.